The `daily-production-report` skill in Anthropic's Claude for Manufacturing plugin counts a duplicate key, mismatch class 8, by the rows that collide at the tab's grain, taking the count from the query. Both numbers are stated: the total rows and the colliding rows. In the skill's example, WO-88201 has three rows. Two of them (509 and 480, both 07:00) collide, and the 95 on the 23:00 shift is its own shift.